Lucía analyzes survey files stored in S3. Her script opens a new run, attaches those files and includes her first instructions in the same call. She wonders whether to resend the instructions when the working environment fails to come up.

With the beta Bedrock API in the Claude Platform docs, she should not resend them. Her call is Create Session:

```
POST /anthropic/v1/sessions
```

The first instructions travel in `initial_events`, and the environment is the session's sandbox. When the session has an `s3_mount` or `s3_object` resource, a request with `initial_events` tries to start the sandbox but does not wait for it. If the sandbox does not start, the session is still created, and the messages it accepted in `initial_events` are kept. Lucía therefore leaves those messages out of any retry.